# How to submit a Message Batch, wait for it and collect its output in the Claude API

A Message Batch in the Claude API is a group of Message creation requests sent together. Working with one involves three stages: sending it, checking on it and reading what it produced.

**Step 1: Send the batch.** Call the Create a Message Batch endpoint, which accepts a batch of Message creation requests.

```
POST /v1/messages/batches
```

**Step 2: Poll until the batch completes.** Polling means asking repeatedly whether work has finished. The Retrieve a Message Batch endpoint serves this purpose, with `{message_batch_id}` standing for the identifier of the batch in question.

```
GET /v1/messages/batches/{message_batch_id}
```

This endpoint is idempotent, meaning that repeating the request has the same effect as making it once. A client can therefore call it again and again while waiting for the batch to complete.

**Step 3: Fetch the results.** The response from the retrieve endpoint includes a field named `results_url`. To access the results of the batch, make a request to that field's URL.

The Claude API also defines an endpoint called Retrieve Message Batch results, which adds `/results` to the batch's path:

```
GET /v1/messages/batches/{message_batch_id}/results
```

It streams the results of the Message Batch as a `.jsonl` file, so the code that handles the response should expect that format. The two `GET` calls are easy to confuse. The path that ends at the batch identifier is the one used for polling, and the path that ends in `/results` delivers the output.